Running `python3 --version` confirms whether Python 3 is available on a machine, and this is the first step that the troubleshooting guidance for hookify recommends when import errors appear. Hookify, a plugin in the Claude Code Marketplace for making custom hooks without editing `hooks.json` files, lists one more step for that problem: making sure that the plugin itself has been installed.